# Initial Connection Versus Mid-Stream Reconnection in a Zoom RTMS Bot

RTMS (Real-Time Media Streams) bots receive Zoom meeting media over WebSockets. The RTMS bot guide in the partner-built Zoom plugin (Anthropic's anthropics/knowledge-work-plugins repository) gives them two separate retry policies, one for the first connection and one for network failures after streaming has begun. All values are customizable defaults.

| | Initial connection | Mid-stream reconnection |
|---|---|---|
| Situation | Opening the WebSocket and completing the handshake | A WebSocket close is detected during streaming |
| Attempt limit | 5 (`connection_max_attempts: 5`) | 3 (`reconnect_max_attempts: 3`) |
| Delay pattern | Constant | Exponential backoff |
| Delay | 5 seconds each time (`connection_retry_delay_ms: 5000`) | 2s, 4s, 8s... from a 2-second base (`reconnect_base_delay_ms: 2000`) |

The initial phase also has a handshake timeout of 10 seconds (`connection_timeout_ms: 10000`). The main difference between the two policies is the shape of the wait. First-time attempts are spaced evenly, five seconds apart. Reconnections begin with a shorter pause that doubles after each try, and the bot stops once it has used its maximum number of reconnection attempts.

Three further timers fall outside this comparison. A keep-alive ping goes out every 5 seconds by default (`keepalive_interval_ms: 5000`); the minimum is 3 seconds, which the guide's code enforces with `Math.max(..., 3000)`. The answering pong is expected within 15 seconds (`keepalive_timeout_ms: 15000`). Before any connection is attempted, the bot waits up to 5 minutes by default for Zoom's `meeting.rtms_started` webhook (`webhook_wait_timeout_ms: 300000`).